The data-visualization skill of Anthropic's Data Analyst plugin gives the title and the subtitle of a chart separate jobs. A title states the insight, and the skill's example is that "Revenue grew 23% YoY" beats "Revenue by Month". A subtitle adds context, namely the date range, the filters applied and the data source.